**`items.tools.agent_toolset_20260401` in `anthropic_beta_agents`**

`items.tools.agent_toolset_20260401` is one of the nested attributes of an agent's tool entry in the `anthropic_beta_agents` data source, part of the Anthropic Terraform provider (public beta). It has two read-only attributes. `configs` is an Attributes List. `default_config` is of type Attributes and is described as the "Resolved default configuration for agent tools."

```text
items.tools.agent_toolset_20260401
  configs         (Attributes List)
  default_config  (Attributes)
```